A contractor writing raw curl calls to Anthropic's hosted agent service, with no SDK, wonders whether he must apply for access and which extra header to send. He also plans to call the endpoints for memory stores.

No application is needed: Claude Managed Agents is in beta and is enabled by default for all API accounts, according to the inventory in Anthropic's launch-your-agent repository (refreshed 2026-09-21). Requests carry a beta header, which the SDK sets automatically but a curl user adds by hand:

```
anthropic-beta: managed-agents-2026-04-01
```

The memory store endpoints are the exception. On `/v1/memory_stores…`, the docs now send a different value in its place:

```
anthropic-beta: agent-memory-2026-07-22
```

He must choose one value per call. Sending both on the same request returns a 400 error, so a helper that attaches every beta value to every call would break.